**Q: What default statistical conventions does the clinical-trial-protocol skill write into a protocol?**

They appear in Section 9.4.1, General Approach, of the protocol generated by Anthropic's clinical-trial-protocol skill (anthropics/life-sciences). Categorical data are summarized as n (%). Continuous data are summarized as mean ± SD, median, range/IQR, min and max.

For inference, alpha is 0.05, two-sided unless specified otherwise, and treatment effects carry 95% confidence intervals. The pre-specified covariates are age, sex, baseline primary endpoint value and stratification factors, with room for other relevant covariates.

General Approach is the first of nine subsections on statistical analyses. The skill marks as critical its instruction that Claude generate all of them, 9.4.1 through 9.4.9, with detailed methods.